**Troubleshooting: the containerized research agent from the Claude Cookbook**

These entries cover the Python research agent that the Claude Cookbook's hosting notebook (May 22, 2026) deploys with the Claude Agent SDK.

**The build cannot find `research_agent/` or `utils/`.** The build context is probably `hosting/`. The image needs both of those directories, so run the build one level up, in `claude_agent_sdk/`, and point to the Dockerfile with `-f`:

```bash
docker build -f hosting/Dockerfile -t research-agent .
```

**The image contains Node and the Claude Code CLI, although the agent is Python.** Both belong there. The Dockerfile packages the Claude Code CLI alongside the agent and the SDK because the SDK drives that CLI under the hood. A container here means a packaged process plus its filesystem: agent code, the SDK, Node and somewhere for sessions to live. The process is one running Python interpreter with the SDK loaded, and it communicates with the Anthropic API.

**The API key is not set.** Copy `hosting/.env.example` to `hosting/.env` and fill in `ANTHROPIC_API_KEY`. Git ignores `hosting/.env`.

**The hosted agent uses a different model than the original.** The hosting layer's default is `claude-sonnet-4-6`, chosen so that test requests cost little. Putting `MODEL=claude-opus-4-6` in `hosting/.env` restores the original research agent's configuration.

**The hosted server's agent cannot read files.** This is intentional. The original agent has WebSearch and Read, while the hosted server keeps WebSearch alone. With no way to upload files to the server, Read could reach nothing except transcripts from other sessions and the container's environment, and a prompt-injected search result could lead the agent to leak them.